**`claude-lock.json` in the Archil EDGAR demo**

`claude-lock.json` records which resources the Archil EDGAR demo's agent and environment files became when `ant apply` created them. Because of that record, editing `agents/edgar-analyst.md` and running `ant apply` again publishes a new version of the same agent. The anthropics/claude-quickstarts repository ignores the file, since every reader creates their own resources. The demo's README advises the opposite for a project of your own: commit it there.